A backend developer notices that a token he had given to Claude Tag was pasted into a busy team channel by mistake. He deletes the credential from its Bundle through the Claude API and assumes the token is now dead.

That assumption is wrong. The beta Delete Bundle Credential endpoint (`DELETE /v1/organizations/claude_tag/bundles/{bundle_id}/credentials/{credential_id}`) changes what Claude Tag does: within about a minute of the deletion, Claude Tag stops sending the credential. It does not revoke the secret at the service that the token belongs to. If he wants the token itself to stop working, he has to revoke it at that service as a separate step.

The timing matters too. For up to about a minute after a successful delete, Claude Tag may still send the credential, and the deletion itself cannot be reversed.